The csharp-lsp plugin is a C# language server plugin for Claude Code, and its README says that it provides code intelligence and diagnostics. It lives in the `/plugins` folder of Anthropic's GitHub repository anthropics/claude-plugins-official. That repository describes `/plugins` as the place for internal plugins developed and maintained by Anthropic, as opposed to `/external_plugins`, which holds earlier third-party plugins and Anthropic's channel plugins.